A conversation in Claude that includes client or donor details is one that staff should not submit feedback on, under the example AI use policy Claude Academy offers nonprofits. That instruction is included only if the organization has feedback turned on. For this reason and so that staff know the current state, the tutorial has the policy declare, among its data-handling lines, whether Claude's feedback buttons are on or off.